The body of a raw HTTP call to the Claude API's Messages endpoint is a JSON object holding fields such as `model`, `max_tokens` and `messages`. The request must label that body as `application/json`, and the header that carries the label is `Content-Type`. It is mandatory, and a streaming call sends it exactly as a non-streaming call does:

```bash
curl https://api.anthropic.com/v1/messages \
  -H "Content-Type: application/json" \
  -H "x-api-key: $ANTHROPIC_API_KEY" \
  -H "anthropic-version: 2026-10-21" \
  -d '{
    "model": "claude-opus-5-6",
    "max_tokens": 64000,
    "stream": true,
    "messages": [{"role": "user", "content": "Write a haiku"}]
  }'
```